One `catch` block in a translation tool for subtitle editors shows "Claude is unavailable" for anything it recognizes. Editors who cancel a job see that message by mistake, and one kind of failure bypasses it altogether.

Both follow from the class tree in the Anthropic TypeScript SDK. A check for `Anthropic.APIError` matches failed connections and 4xx or 5xx responses, and it also matches `APIUserAbortError`, thrown when the app aborts a request. It misses a plain `AnthropicError`, the parent class of `APIError`, which means the SDK itself failed. One example is refusing to send a non-streaming request whose `max_tokens` exceeds 21,333 when no `timeout` is set.

```typescript
try {
  await client.messages.create(params);
} catch (err) {
  if (err instanceof Anthropic.APIError) {
    // connection failure, 4xx/5xx response, or an abort
  } else {
    // includes a plain AnthropicError from the SDK
  }
}
```

Cancellations need their own handling inside the first branch.